**Three Ways to Exercise the Tools in the computer-use-best-practices Demo**

The `first-run` skill in Anthropic's claude-quickstarts repository, which has Claude guide newcomers through the macOS-only computer-use-best-practices demo, describes three ways of using the demo's tools.

| | Browser-only task | Desktop task | Tool panel |
|---|---|---|---|
| Who calls the tools | The model | The model | The user, by hand |
| Place in the skill | First task | Optional follow-up | Optional follow-up |

**Browser-only task.** This task uses the headless browser tool alone, so nothing on screen moves:

```bash
CU_ENABLE_COMPUTER_USE_TOOLS=false python -m computer_use \
  "Navigate to https://en.wikipedia.org/wiki/Special:Random three times, \
   take a screenshot each time, then summarize what you saw."
```

It can go ahead without macOS permissions, which only the desktop `computer` tool needs. Those permissions can be inspected beforehand with a preflight that warns without failing, and Claude explains any warnings it prints:

```bash
python -c "from computer_use.preflight import check_and_warn; check_and_warn(require=False)"
```

**Desktop task.** After Screen Recording and Accessibility have been granted in macOS, the user can try:

```bash
python -m computer_use "open TextEdit and type hello world"
```

This one moves the real mouse and keyboard, and the skill has Claude repeat that warning before the user runs it. The demo's README strongly discourages running the agent outside a virtual machine, says there are no safeguards against it capturing sensitive information or deleting data, and advises a disposable macOS VM.

**Tool panel.** One of the demo's dev UIs takes the model out of the loop entirely, so that a person can invoke each tool manually:

```bash
python -m uvicorn dev_ui.tool_panel.server:app --reload
```